**New to MCP Events here. How do I see what I can subscribe to, and what arguments each event takes?**

Call `events/list`. In MCP Events, the Beta Model Context Protocol extension for subscribing to upstream events, that method returns the server's event types. Each event type is described by four things:

- `name` identifies the event type.
- `inputSchema` describes the arguments you can pass when subscribing.
- `payloadSchema` describes the data that the event delivers.
- `delivery` lists the delivery modes it supports, drawn from poll, push and webhook.

So `inputSchema` answers your question about arguments, `payloadSchema` tells you what will come back, and `delivery` tells you which ways of subscribing are open to you for that event type.